The MCP connector, a beta feature of the Claude Messages API set through the `mcp_servers` parameter, lets the API connect to a Model Context Protocol (MCP) server without a separate MCP client in your code. It fits one case well: the server is remote, it is reachable by URL, and tool calls are all you need from it. Outside that case, the Anthropic SDK's client-side MCP helpers are the intended route. They cover local servers, MCP prompts, MCP resources, and applications that want more control over the connection while using the base SDK.